**Q: Does "Delegation" in the AI Fluency 4Ds just mean handing my tasks off to an AI?**

Not quite. In the 4D Framework for AI Fluency, Delegation is the act of deciding what work should be done by humans and what work should be done by AI. Keeping a task for yourself is as much a Delegation decision as passing one to AI. A teacher who looks at the week's lesson planning and parent communication and sorts out which parts need a person and which AI could handle is practicing this competency.

Delegation belongs to the Delegation-Diligence loop, the pair of competencies that guides higher-level decisions about when to use AI. Its partner, Diligence, means taking responsibility for how you use AI. Claude Academy's AI Fluency for K-12 Educators course covers both.